The Connectors UI is where the Claude Code desktop app adds Model Context Protocol (MCP) servers, which give Claude Code tools beyond its built-in set. It's one of several routes, because every Claude Code surface can connect to MCP servers. The CLI uses the `claude mcp` commands, and VS Code and cloud sessions are able to connect to these servers as well.